Two kinds of client send an API key over a customer's token when both are available: the `ant` CLI, and an Anthropic SDK client that picks up its token from the environment variable `ANTHROPIC_AUTH_TOKEN`. In Claude Platform Linked billing (beta), the result can be that Anthropic bills you for a request intended for the customer. For a CLI command, put the customer's OAuth access token in `ANTHROPIC_AUTH_TOKEN` and make sure that `ANTHROPIC_API_KEY` is unset wherever the token is used.